The word "investments" took on two meanings within a single comparison of Uber's and Lyft's 2021 10-K filings. Three sub-answers treated it as dollar amounts, citing acquisitions, purchases of securities, term deposits and net cash provided by investing activities. The remaining one, about Uber, described spending on the business itself: incentives, expanding markets, research and development, marketing, hiring and new products. These sub-answers came from running "Compare the investments made by Uber and Lyft" through `SubQuestionQueryEngine`, LlamaIndex's query-decomposition engine, in a Python Claude Cookbook notebook dated March 1, 2024 that sets `claude-opus-5-5` as the LLM.